Analyzing a long academic paper, a research document or a dataset requires an assistant that can take in a large amount of text. A student can upload hundreds of pages for this kind of analysis, in file types such as PDF, DOCX, CSV, TXT and HTML, among others. Two features of Claude for Education make this possible: file uploads and the enhanced context window. Both are included with a university-sponsored account, although the university may customize features or apply specific policies.